**`auth.mcp_oauth.expires_at`**

`expires_at` records when `access_token_wo`, the OAuth access token for an MCP server, expires. It is a string in RFC 3339 format within the `auth.mcp_oauth` block of the `anthropic_beta_vault_credential` resource in the Anthropic Terraform provider, and the time must be in the future. Whenever `access_token_wo` changes, set `expires_at` to the new token's expiry as well. Otherwise the new token keeps the old expiry.

```terraform
mcp_oauth = {
  access_token_wo         = "example_access_token"
  access_token_wo_version = 1
  expires_at              = "2030-01-01T00:00:00Z"
}
```